**Code review flagged my Skill's global install step**

*My Claude Code Skill starts by installing its helper package globally so that later runs are quicker. The reviewer rejected it. It works on my machine, so what's the objection?*

Your reviewer is following the guidance for Agent Skills in Claude Code, where global package installation is discouraged. A Skill there runs on the user's own computer, and a global install can interfere with that computer. Change the step so that the package is installed only locally. Note that this is the rule for Claude Code specifically. If the same Skill is later uploaded to the Claude API, even a local install won't run, because that surface allows no package installation during execution and offers pre-installed packages only.